**Placement and address of the self-hosted Agent Proxy VM**

The self-hosted Agent Proxy, in public beta, is the proxy that Claude Code self-hosted runners connect through, and it runs alone on its own Linux VM, apart from runners and sessions. Its address must be fixed, since the runners' egress rule (the outbound rule limiting where runners may connect) and their hosts entries both name it. SSH to the VM is allowed only from the network the administrator connects from.